`supplier-quote-request`, a skill in the Claude for Manufacturing plugin, has two gates, points at which a human must act. At the first, the buyer releases the RFQ (request for quote) package. At the second, the buyer sends the emails to suppliers. The skill drafts one email per supplier for that purpose, and its quick start notes of this step: "Nothing is sent here".